One step in handling a request, such as a model request to Claude or a tool use, is called a span. The complete record of that request's path through a system, with all of its steps, is called a trace. Both terms come from OpenTelemetry, which the Claude API and the Anthropic SDK use for tracing. It belongs to no single vendor, and most observability platforms work with it.